Two new hires at a language-learning app company try their company logins against the server that hosts the lesson-writing agents. One gets a `401`, the other a `403`, and both ask the operator whether it's the same problem.

On a self-hosted Claude Managed Agents server with single sign-on through an OpenID Connect (OIDC) provider, these are different failures, and the server log tells them apart.

A `401` means that the token failed a check. The operator searches the log for a line containing `oidc token`, which also gives the reason.

A `403` at sign-in means that the groups in the token match no `roles` entry, the list in the `auth.issuers` settings that maps groups to `admin`, `developer`, or `user`. The log line for this case contains `token holds no role`. For the second hire, the operator compares the token's groups with the `group` values under `roles`.